**`/claude-api managed-agents-onboard` permission default (Claude Code 2.1.318)**

```
/claude-api managed-agents-onboard
```

This Claude Code command got a new default in version 2.1.318. It gives a new agent's built-in tools, and a quickstart template's MCP tools, the `auto` permission policy, which is labeled "Judge risky actions". The default matches the Claude Console. A user who does not want it can opt out by saying "run without asking".